A market-research agent moving from Claude Opus 4.7 to Claude Opus 5.6 works through many tool calls per job. Its developer wrote "don't use too many tokens" in the prompt, which gives the model no actual figure to work with.

A task budget, a beta feature, addresses this. It tells Claude Opus 5.6 the number of tokens available for a full agentic loop, meaning the whole run of tool calls and turns that make up the job. Messages API requests that use one need the `task-budgets-2026-03-13` beta header.

Trying task budgets is a recommended change for applications that migrate to Claude Opus 5.6 from Claude Opus 4.8, Claude Opus 4.7, Claude Opus 4.6, Claude Opus 4.5, or Claude Opus 4.1. This agent's starting model is among them.